Nadia writes a storytelling app for bedtime tales and needs to know whether each generated story sounds gentle. No string match can detect gentleness, and she cannot read hundreds of stories after every prompt edit.

Model-based grading suits her case. As described in the Claude Cookbook recipe "Building evals" (March 3, 2024), whose Python code uses `claude-opus-4-8`, the method consists of writing a grader prompt: a prompt that has Claude score the outputs of an eval. The recipe describes Claude as highly capable of grading itself and able to grade a wide variety of tasks that might historically have required humans. Its two examples are analysis of tone in creative writing and accuracy in free-form question answering.

Nadia's task is the first of those. She writes a grader prompt about the tone she wants and runs each story through it.